# Questions a Lab Head Might Ask About AI Fluency for Scientists

**What is it?**
AI Fluency for Scientists is a beta course on Claude Academy. It is a structured program for learning to approach scientific work in an AI-fluent way.

**How much time would my group need?**
About 3 hours covers all 40 lessons. A single lesson lasts between 2 and 7 minutes, and most lessons are exercises done hands-on in Claude.

**Half of my group has never used AI. Can they take it?**
Yes. No AI experience is needed. The course is written for working scientists in the life sciences, covering bench, computational and clinical work.

**Do people get a badge at the end?**
No. This course offers no completion badge.

**What will each person have made?**
Each learner builds a workspace in which Claude already knows their research, an agent that finds the field's new papers and reports weekly, and a benchmark of five tasks that shows whether a new model is better at their work.

**Why build a benchmark when models come with published scores?**
The course's reasoning is that new models appear often and their public scores reveal little about an individual scientist's work. A personal benchmark is a repeatable way to measure whether AI is improving at the tasks that scientist cares about. When a model comes out, the scientist can tell within minutes whether it does those tasks better. The course also has learners decide ahead of time what they will do when a model proves better.